Anthropic's customer case study on Lovable carries the headline "Lovable helps anyone create software 20x faster with Claude." Lovable is a software startup whose product builds apps from plain-language descriptions, and Claude is Anthropic's AI model. The 20x speed figure is the claim that the case study makes in its title, and it applies to creating software on Lovable with Claude.